**Least code for Claude API access from a pod**

The shortest route from an EKS pod to the Claude API under Workload Identity Federation leaves the client constructor empty, as in this Python example:

```python
import anthropic

client = anthropic.Anthropic()
message = client.messages.create(
    model="claude-opus-5-6",
    max_tokens=1024,
    messages=[{"role": "user", "content": "Hello from EKS"}],
)
```

This works because the SDK reads its federation settings from the environment on its own. The pod supplies the token path, rule ID, organization ID, service account ID and workspace ID through `ANTHROPIC_IDENTITY_TOKEN_FILE`, `ANTHROPIC_FEDERATION_RULE_ID`, `ANTHROPIC_ORGANIZATION_ID`, `ANTHROPIC_SERVICE_ACCOUNT_ID` and `ANTHROPIC_WORKSPACE_ID`.